Four Claude API requests in a time-sorted log have three gaps between them. If two gaps are no longer than the prompt cache's time to live (TTL) and one is longer, the estimate counts two cache hits. Each gap is measured from the previous request, since a read refreshes the entry, and a gap exactly equal to the TTL still counts as a hit. This method, useful when an application logs timestamps but no usage data, is the TTL walk.